**What's actually inside a Claude organization data export?**

*New Primary Owner on an Enterprise plan here. Before I request an export, what should I expect to get?*

The organization data export, which Primary Owners of Claude Team and Enterprise plans can run, contains conversation data and the user data for your organization. Artifacts appear in it as links. Don't expect two things: the Word, Excel, PowerPoint, and PDF files that Claude creates are left out, and so is security center attestation data. If someone needs one of those generated documents, they can download it from the chat while it's still available.